**Cleaning a `tool_result` that holds injected instructions**

A `tool_result` block answers a `tool_use` block in a Claude API conversation, so it has to stay even when its content carried injected instructions. On models with preserved thinking, such as Claude Opus 5.6, replace only the content with a short note:

```json
{ "type": "tool_result", "tool_use_id": "toolu_01", "content": "Removed." }
```

Turns that followed the injected result might have acted on it already. Review the tool calls made since then and undo whatever needs undoing.